**Q: I baked a clone of our monorepo into the runner image. How do I tell whether the Claude Code self-hosted runner is actually using it?**

Start the runner with `--log-level debug`, then start a session on that repository and read the log. When the runner uses your pre-warmed clone (a clone you supply so sessions skip the cold clone), it logs `Prefetched repo found at` followed by the clone's path.

If you see `No prefetched repo, fresh init at` instead, the runner found no usable clone at the path printed in that line. Check three things: the clone sits at that path, the runner's user owns it, and it has a remote named `origin`. Self-hosted environments for Claude Code are in public beta on Team and Enterprise plans.